**The `d` shortcut and the Inspector tabs**

`d` is the key that toggles the Inspector, the side panel of the Console session viewer for Claude Managed Agents (Developers and Admins only). The panel has five tabs: **Session**, **Events**, **Tools**, **Resources** and **Threads**. **Session** contains details, metadata and a chart of cumulative cost against the budget. **Tools** covers every configured tool with its call counts, failures and median duration, and can jump to any call.